To send a Zoom Team Chat message as the authenticated user, an integration makes an HTTP POST request to Zoom's API. According to the team-chat skill of the Zoom plugin, a partner-built Claude plugin in anthropics/knowledge-work-plugins on GitHub, the request goes to the host `api.zoom.us` under the path `/v2/chat/users/me/messages`. Written out in full, the Team Chat API call is:

```
POST https://api.zoom.us/v2/chat/users/me/messages
```